An owner of a Claude for Government organization may wonder whether a setting changed during guided setup differs from one changed on the corresponding page of the organization admin portal. It does not. Either route produces the same change, because what the organization setup wizard alters is what the portal's matching pages alter.